Product roadmaps, project planning and coordination are the areas that Claude guides, with real authority, in one approach to running a company presented at Code w/ Claude 2026. That approach also aims to make company operations fully legible to Claude. It comes from the session named "Claude & the self-driving company".